# Quick reference: filtering keys and rate limits with curl on version `2026-10-21`

Raw HTTP requests to the Claude Admin API carry an `anthropic-version` header every time. The examples authenticate with an Admin API key (`sk-ant-admin...`) and select `2026-10-21`, the version that newer SDK and `ant` CLI releases send by default.

```bash
curl "https://api.anthropic.com/v1/organizations/rate_limits?group_type=$GROUP_TYPE" \
  -H "x-api-key: $ANTHROPIC_API_KEY" \
  -H "anthropic-version: 2026-10-21"

curl "https://api.anthropic.com/v1/organizations/api_keys?workspace_id=$WORKSPACE_ID" \
  -H "x-api-key: $ANTHROPIC_API_KEY" \
  -H "anthropic-version: 2026-10-21"
```

Both filters work as they did before. The responses are different, and no error flags the difference.

**Rate limits.** Look for the value at `group.type`; the response field `group_type` is gone. This holds for organization and workspace rate limit lists and for the response to setting a workspace's limits.

**API keys.** List, retrieve and update responses describe a key's reach with `scope` in place of `workspace_id`, and the values differ:

| Key | `2023-06-01` | `2026-10-21` |
| --- | --- | --- |
| In the Default Workspace | `workspace_id` is `null` | `scope.workspace_id` is that workspace's real ID |
| For all workspaces | `workspace_id` is `null` | `scope: {"type": "organization"}`, without `workspace_id` |

A key in any other workspace also has its workspace's ID in `scope.workspace_id`. The two rows above were indistinguishable by `workspace_id` on the older version and are distinct on the newer one.

**Elsewhere.** Version `2026-10-21` silently removes old fields from RBAC group, RBAC group member, RBAC role and Claude Enterprise Analytics responses too.